**Q: I added a custom connector for our internal API in Claude Tag, but Claude says it can't use the credential. Where do I look first?**

Go to the **Claude's connectors** tab in **Organization settings > Claude Tag** and open the connector. Custom connectors are listed under **Custom hosts**. On the connector's page, read the **Access from** table. A status of **Not enabled** means that no allow rule sends the credential yet, and the fix is to click **Enable** and confirm. If a teammate submitted the credential through a setup link, it may instead be waiting as **Approval needed** on the **Requests** tab of **Notifications** or **Home** in admin settings.